**Why don't eager tools run right away on a resumed turn?**

*I continue a turn with a `resumption` token in the Anthropic Python SDK tool runner, with `stream=True` and `run_tools_eagerly=True`. Nothing executes during streaming this time. And could calls get repeated?*

That is the expected behavior under `resumption`, a beta feature. Eager mode in `client.beta.messages.tool_runner()` usually runs each tool as soon as the model finishes writing its call. When a `resumption` token continues a turn that has calls waiting, the runner holds those calls, and no call of that reply runs until your loop body ends.

Repeats are possible. Once the loop body ends, the held calls run even if an earlier runner already ran them. For tools that aren't safe to run twice, use the loop body to check the held calls, which `runner.deferred_tool_calls` lists after the stream ends.